`permission_mode.dangerously_always_allow`, when listed in the Claude Office add-in's `disabled_features` key, removes the "Dangerously always allow" button from approval cards. Without the button, users can't switch to the "Skip all permissions" mode. Users already in that mode are moved to "Accept all edits". If `permission_mode.accept_all_edits` is listed as well, they are moved to "Ask before edits" instead.

```bash
disabled_features='permission_mode.dangerously_always_allow'
```